**Giving an agent its own instructions in the Claude Agent SDK**

Developers who want neither the minimal default system prompt (the default since v0.1.0) nor Claude Code's preset can write their own text and pass it directly as a string, with no preset object around it. Python code supplies the string to `ClaudeAgentOptions` as `system_prompt`, while TypeScript code places it under `options` as `systemPrompt`.

```python
async for message in query(
    prompt="Hello",
    options=ClaudeAgentOptions(system_prompt="You are a helpful coding assistant"),
):
    print(message)
```

```typescript
query({ prompt: "Hello", options: { systemPrompt: "You are a helpful coding assistant" } });
```